**Entry points of the `canary` demo CLI**

`canary` is the small command-line file parser analyzed in the Claude Cookbook recipe "The vulnerability detection agent" (April 22, 2026), which runs claude-opus-4-7 through the Python Claude Agent SDK. The sample refined threat model lists five entry points for it:

1. The `argv[1]` path, opened with `fopen(..., "rb")`.
2. The first 4096 bytes of file contents, dispatched on `buf[0]`.
3. The `parse_alpha` payload (`A` prefix).
4. The `parse_bravo` payload (`B` prefix).
5. The `parse_charlie` payload (`C` prefix).